**Source ranking in competitive-analysis**

The `competitive-analysis` skill in anthropics/financial-services gives an order of precedence for use when research sources conflict:

1. 10-Ks and annual reports, which are audited
2. Earnings calls and investor presentations, which are management commentary
3. Sell-side research, meaning analyst estimates, useful for sizing private companies
4. Industry reports such as those from McKinsey or Gartner, for market sizing and trends
5. News, for recent developments only and verified against primary sources